Olu, an IT administrator at a manufacturing company, inherited a script that prints the team's uploaded equipment manuals. It was written for the Claude API directly, and the company now uses Claude through Microsoft Foundry. He needs to know what to change.

Two things differ for List Files (`GET /v1/files`, beta Files API) on Microsoft Foundry: the URL and the authentication header. The host is built from the Foundry resource name, the path gains an `/anthropic` prefix, and the key travels in an `api-key` header in place of `Authorization: Bearer`:

```bash
curl https://$ANTHROPIC_FOUNDRY_RESOURCE.services.ai.azure.com/anthropic/v1/files \
    -H 'anthropic-version: 2026-10-21' \
    -H "api-key: $ANTHROPIC_FOUNDRY_API_KEY"
```

The `anthropic-version: 2026-10-21` header stays the same. Olu sets `ANTHROPIC_FOUNDRY_RESOURCE` and `ANTHROPIC_FOUNDRY_API_KEY` in the script's environment and reads the manuals' metadata from the `data` array.